**Q: We're new to Claude Enterprise. At what point do we work out who gets which Claude tools and connectors?**

That is the Access decision, the second of the five decisions in a Claude Enterprise rollout. It settles which surfaces and which connectors each group gets. "Surfaces" means the places where members use Claude. Notice that the unit is the group: that reach depends on the groups already existing, so you make the Structure & Identity decision (how many organizations you run and which groups live inside them) first. Once Access is settled, it in turn shapes Governance, the decision about who can build and share customizations.